**Briefing: Canto and its agents on Claude**

*The company.* Canto makes digital asset management software, which thousands of organizations use to organize, find, and share their brand content. It was founded in 1990, is backed by JMI Equity, and has about 260 employees.

*The leader.* Wain Kellum joined Canto in August 2022. Anthropic's "Voice of the CEO" customer story on Canto credits him, as CEO, with moving the company toward an agentic operating model, one in which the company's own AI agents carry out part of its work. Kellum is not an engineer, but he believes that leading today requires becoming a builder. He began with a simple app and then made a version for the Apple App Store with Apple Health integration. That project had him using Claude Design, Claude Code, and a browser sidebar for the web server, the database server, and the Apple developer tasks.

*What the agents do.* According to the story, Canto's agents on Claude:

- perform go-to-market (GTM) functions
- handle half of the support tickets
- commit code, and work on code review and quality assurance (QA)
- close out manual work in finance

*One deployment up close.* The revenue operations (RevOps) team runs 15 Claude-powered agents in Slack. They pick up Salesforce requests, debate the right solution, and build it, and a human approves each stage. What they learn goes back into shared documentation, which Kellum says makes each ticket speed up the next.

*The financial result.* The story reports that running agents on this work is adding 5 points of cash EBITDA (earnings before interest, taxes, depreciation, and amortization) in 2026.